A grant-writing startup has two services to move to Claude Sonnet 5.6. One builds its own `messages` array and replaces the system prompt when a user picks a different funder. The other lets the Claude Agent SDK keep the history. The lead wants to know where to begin.

The goal is append-only conversations, because Claude Sonnet 5.6 by default returns a 400 error if the system prompt, tools or earlier messages change ahead of a thinking block that is sent back. The first step is to search the code for anything that modifies what was already sent. The second is to replace each edit found; instructions and tools, for instance, can be changed without editing earlier content.

The first service's funder swap is such an edit and needs replacing. The second service might need no changes, because a product such as the Claude Agent SDK manages its history.